**How a file path can escape `/memories`**

A path such as `/memories/../../secrets.env` looks as if it belongs to the memory directory, yet it can reach a file outside it. Using such a path to leave the permitted directory is a directory traversal attack. Applications that implement the Claude API's memory tool, which gives Claude persistent files across conversations, must defend against it themselves, because the tool is client-side and their own code performs the file operations. The requirement has no exempt command: `view`, `create`, `str_replace`, `insert`, `delete` and `rename` all need each of their paths checked.